**Can smart reports help with performance reviews?**

*I heard Claude can write reports on how my team uses it. Could I use those to see who's pulling their weight before review season?*

No. The feature is smart reports, in Claude Enterprise Analytics, and they aren't designed for evaluating individual performance or making employment decisions. They shouldn't be used for either purpose.

A smart report is a report that Claude writes about how a team uses Claude, drawn from a sample of the team's sessions. It shows workstreams and types of output with spend attached at list price, which helps you understand what spend is going toward. Smart reports are off by default.